**An empty variable in a cleanup script**

Bram's plugin clears a scratch folder automatically. The folder's path comes from a variable, `SCRATCH_DIR`, that he defined on his laptop. Before using the plugin on the team's Linux server, he asks whether the script behaves the same there.

It may not. In an SSH remote session, Claude Desktop copies the plugin's `hooks` directory to the host, and the hooks run with the host's environment. A variable that only the device sets, and that Claude Desktop doesn't send, is empty on the host. A hook that deletes or writes under the path in that variable can then delete or write other files.

The hook runs as the SSH user, outside the sandbox, and nobody is asked first. Bram should review each variable that his hooks use in a path and not assume that laptop values exist on the host.